**Q: If I finish AI Fluency for Small Businesses, do I get anything I can show people? I figured I'd have to screenshot my quiz score as proof.**

A screenshot isn't necessary. Once you pass the final quiz of AI Fluency for Small Businesses on Claude Academy, a completion badge is added to your account. You can view the badge there and share a verifiable link to it. The condition is passing: the badge arrives after you score 80% or higher on the 7-question quiz, so reaching the end of the course material without passing the quiz does not meet that condition.